**Two teams share our Anthropic account through separate workspaces and keys. What can I query to split Claude costs between them?**

Use the Usage and Cost Analytics API, which Anthropic launched in beta on October 29, 2026. It came with two endpoints: `/v1/organizations/analytics/usage` reports token usage, and `/v1/organizations/analytics/cost` reports cost. Because it launched as a beta, requests need the `analytics-usage-cost-2026-08-24` beta header.

For your split, group the results by workspace or by API key. The endpoints also filter and group by other dimensions, such as model and the user or service account behind each request, so you could narrow one team's figures to a single model. The launch covered both Claude Console organizations and Claude Enterprise organizations.